**Which number becomes the enrollment target**

The number of participants that a generated protocol aims to enroll is the total after adjusting for dropout, called `adjusted_n_total`. It is reported to the user alongside `n_per_arm`, the sample size for each arm, and `n_total`, the total before adjustment. All three are destined for Section 9.2, Sample Size Determination. Claude presents them after a successful calculator run because Step 4 of Anthropic's clinical-trial-protocol skill, in the anthropics/healthcare repository, directs it to.